**Can Claude actually change what's showing inside my MCP App, or can it only open it?**

I built an MCP App that renders a shopping list in Claude. Right now the user has to click around in it themselves. Is there a way for them to say "add milk" in the chat and have it show up?

**Answer:** Yes, through an app tool. An app tool is a tool that your MCP App registers so that Claude can change what the app displays while a user has it open. In your case, the user asks Claude to add milk, Claude calls the tool, and milk appears in the list on screen.

Availability is limited: app tools don't exist in every organization or every conversation, so check whether your organization has access before you depend on them.